**Service accounts belong to the organization, so they can act in all of our workspaces automatically, right?**

No, only in one. A Workload Identity Federation (WIF) service account (`svac_...`, the non-human identity that federated tokens act as) has an implicit membership in your Claude organization's default workspace and nothing more. Membership is a precondition: federated tokens can act in a workspace only if their service account belongs to it.

For any workspace besides the default, add an explicit membership first. The Admin API handles this with `POST` on `/v1/organizations/service_accounts/{service_account_id}/workspaces`, and `GET` on the same path shows the explicit memberships. Authenticate with an `org:admin` OAuth token. The default workspace needs no such call.